Epiq AI, the Claude marketplace plugin for fact research in legal and compliance matters, handles data security and governance through the permissions and controls of Epiq AI itself, according to its listing. The listing's claim is that the same Epiq AI permissions and controls apply when the plugin surfaces project and matter information directly in Claude.